**`usage.output_tokens_details`**

`output_tokens_details` is an object (or null) in the `usage` section of a response from Claude's beta Messages API. It breaks output tokens down by category and is a read-only decomposition meant for observability. One example of what it shows is how many of the billed output tokens went to internal reasoning, which may have been summarized before being returned to you. It does not replace `output_tokens`, which remains the inclusive, authoritative total used for billing.